Leaving out thinking blocks is allowed on the Claude API in three forms: from the start of the history (oldest first), from the end, or all of them. The blocks that are kept must remain an unbroken run of the original sequence. With thinking blocks A, B, C and D in order, keeping C and D, keeping A and B, or keeping none all qualify. The cost is the removed reasoning; the kept blocks stay valid under the preserved-thinking check.